**Supplying a Claude API key to a LlamaIndex pipeline in Python**

A LlamaIndex pipeline that calls Claude needs an API key. In the March 1, 2024 Claude Cookbook notebook "RAG pipeline with LlamaIndex", the key is not passed as an argument when the LLM object is built; it is placed in the process environment during the API key setup step instead:

```python
import os
os.environ["ANTHROPIC_API_KEY"] = "YOUR Claude API KEY"

from llama_index.llms.anthropic import Anthropic
llm = Anthropic(model="claude-opus-5-5")
```

Your own key goes where the placeholder text stands, and the variable that carries it is named `ANTHROPIC_API_KEY`.